The description of a pottery studio's order tool has grown into a paragraph, most of it showing what a valid call looks like. The Go developer who maintains the shop assistant wants a tidier home for those samples.

The Claude API supports input examples: sample arguments attached to a custom tool's definition. In the Anthropic Go SDK they go in `InputExamples` on `anthropic.ToolParam`, typed `[]map[string]any`, where each map is one sample input. The field is not beta and needs no header. For a `lookup_order` tool whose `anthropic.ToolInputSchemaParam` requires a string `order_id`, the definition reads:

```go
{OfTool: &anthropic.ToolParam{
    Name:          "lookup_order",
    Description:   anthropic.String("Look up an order by id. Returns it as JSON."),
    InputSchema:   anthropic.ToolInputSchemaParam{Properties: map[string]any{"order_id": map[string]any{"type": "string"}}, Required: []string{"order_id"}},
    InputExamples: []map[string]any{{"order_id": "A-1001"}},
}},
```

The entry sits in the request's `[]anthropic.ToolUnionParam`, and the description returns to one line.